**No preference on my end. Where would Anthropic rather I put the Cloud Storage bucket for Claude's safety data, and why?**

Anthropic recommends `us-east5`. With customer-owned storage, a feature of Enterprise Frontier Safeguards (in beta), a workspace's Sealed Safety Data is kept in a bucket in your own cloud account, and Anthropic reads and writes a Google Cloud Storage bucket from `us-east5`. A bucket placed in some other region can affect your network transfer costs. You may still pick any region that the **Connect storage** dialog in the Claude Console shows in its **Google Cloud region** list, but with nothing pulling you elsewhere, `us-east5` is the one to choose.